The practice-area table in the `cold-start-interview` skill, part of Anthropic's legal-clinic plugin in anthropics/claude-for-legal, names common documents that clinic students draft. Its immigration row lists four: the asylum application (I-589), a motion to change venue, a client declaration and a FOIA request. Its housing row also lists four: an eviction answer, a demand letter, a repair request and a motion to stay. The table accompanies the question about which documents students draft most often, whose answers become the template set for the `/draft` command.